**Which HTTP method does what to a FHIR resource**

Creating a FHIR resource means sending `POST /[ResourceType]`, and the server replies with status 201 plus a Location header. An existing resource is addressed as `/[ResourceType]/[id]`: `GET` on that path reads it, `PUT` updates it, and `DELETE` removes it with a 204 response. This mapping of methods to operations comes from the RESTful endpoints list in the fhir-developer skill, Anthropic's FHIR API development guide in the Claude for Healthcare plugin.